Reading the `anthropic_access` events that Access Transparency produces when Anthropic personnel view your data takes two steps everywhere except Claude Platform on AWS, which signs requests with AWS credentials. First comes setting up the Compliance API and creating a key; second comes pulling the events from the Activity Feed. The key must be able to read that feed, and it can be either an Admin API key or a Compliance Access Key.